While wiring up an autonomous helper that compiles weekly scouting reports for a football club, a developer writes three HTTP functions: one defines the helper, one sets up its environment and one starts a run. She attaches the beta header only in the last function, guessing that setup calls can do without it.

That guess needs correcting. The product is Claude Managed Agents, Anthropic's fully managed harness for running Claude as an autonomous agent, launched in beta on April 8, 2026. At launch, creating agents, configuring containers and running sessions were all done through the API, and all endpoints required this beta header:

```
managed-agents-2026-04-01
```

All three functions therefore need it. The simplest fix is to set the header once in the shared HTTP client that her Claude Managed Agents calls pass through.